Comparing a first delivery and a retry of the same Claude Managed Agents webhook event shows one identifier that has not moved, and it can be read in either of two locations. Inside the JSON body it is the top-level `id`, a `whe_`-prefixed string. On the HTTP request it is the `webhook-id` header. The two are always equal for a given delivery, and because the identifier is per event and not per delivery, neither can be used to tell one attempt from another. That stability is what makes the value suitable for deduplication.